A platform engineer at a game studio is scripting per-person settings for Claude for M365 and wants to know which values will actually reach the add-in. The studio never registered its own Entra app, so sign-in uses the default, Anthropic's Microsoft Entra application.

That application passes only eight keys from a user's extension attributes, the per-user values in the directory that arrive as ID token claims when the manifest sets `entra_sso=1`:

- LLM gateway: `gateway_url` and `gateway_token`
- Bedrock direct: `aws_role_arn` and `aws_region`
- Vertex AI direct: `gcp_project_id`, `gcp_region`, `google_client_id`, and `google_client_secret`

Two of them, `gateway_token` and `google_client_secret`, are credentials. The engineer should keep those out of extension attributes, which other tenant members can likely read, and can return them from a bootstrap endpoint, a service that answers each signed-in user with only their own values.